All development of Kindora, a prospecting tool for nonprofits, had been done by one person working through Claude Code since December, Anthropic's case study reported, with features shipped in direct response to user requests. That person trained in chemical engineering and worked in philanthropy, not in software, and building web applications was new to him until he took up AI coding tools a few years before. He is Kindora's co-founder, Justin Steele.